**How to connect Claude to Jitter and make a first request**

These steps follow the Claude marketplace listing for the Jitter connector, which lets Claude work in files on the Jitter motion design platform.

1. **Have a Jitter account.** Connecting requires one.
2. **Sign in with OAuth.** OAuth is the sign-in method the connector uses.
3. **Approve access to your files.** The approval includes write access, which Claude needs in order to create and edit designs. The listing states that Claude only acts on files in your account.
4. **Choose a kind of request.** The listing suggests five, each with a sample prompt:
   - From brief to content: "Using the product launch brief we just worked on, create 3 animated social posts in Jitter."
   - On-brand creation: "Use our brand guidelines to create an animated announcement for our new feature."
   - Content at scale: "Create 5 variations of this campaign with different headlines and calls to action."
   - Repurpose content: "Adapt my product launch animation into square, vertical, and widescreen formats."
   - Iterate on existing work: "Find my Launch Campaign file, make the animations more dynamic"
5. **Finish in Jitter.** Whatever Claude makes is, by the listing's account, a fully editable Jitter file. Open it in Jitter to refine the content, preview it and export it.

The first three prompts ask Claude to make new content from a brief, brand guidelines or a campaign, and the last two start from an animation or file you already have.